At month end, bookkeepers ask an accounting assistant to reconcile thousands of ledger entries and then wait minutes with no reply. The developer, working on Microsoft Foundry (hosted on Azure), saw a colleague solve the same wait with Claude Opus 5.6 on Microsoft Foundry (hosted on Anthropic) and plans to copy that setup.

The colleague used async tools on the Messages API: the application reports the slow call as running and sends the outcome later. The approach transfers, but the model does not. Microsoft Foundry (hosted on Azure) offers async tools for seven models: Claude Opus 5.5, Claude Opus 5, Claude Opus 4.8, Claude Sonnet 5.6, Claude Sonnet 5.5, Claude Sonnet 5, and Claude Haiku 5.5.

This is shorter than the Anthropic-hosted list. It leaves out every Claude Fable model, every Claude Mythos model, and Claude Opus 5.6. Claude Opus 5.5 is an Opus option that works on Azure hosting.